**Q: I already built the container for the local Docker tier of the Claude Agent SDK hosting cookbook. I assume the Kubernetes tier needs a differently designed agent image?**

It doesn't. The Kubernetes tier (Tier 3) of the hosting cookbook in anthropics/claude-cookbooks uses the same agent image that Tier 1, the local Docker tier, builds from `hosting/Dockerfile`. The cookbook sums it up as "Same image, different machinery." What changes is what surrounds the image. Instead of a single container or a Modal sandbox, a gateway service gives each session its own pod, and the Kubernetes cluster enforces what that pod is able to reach over the network.